In a shared notes file, a developer at a dog-grooming chain finds a colleague's cURL command for drafting appointment reminders with Claude. It reads a key from an environment variable. He has no key, since he set up his laptop by signing in through the browser with `ant auth login`.

The Claude Messages API takes each kind of credential in its own header, so he swaps one line. The colleague's API key travels like this:

```bash
-H "x-api-key: $ANTHROPIC_API_KEY"
```

A sign-in from the `ant` CLI, the Claude Platform command-line tool, travels as a bearer token, which the CLI prints on request:

```bash
-H "Authorization: Bearer $(ant auth print-credentials --access-token)"
```

Everything else in the command stays as written: the `POST` to `https://api.anthropic.com/v1/messages`, the `content-type: application/json` header, the `anthropic-version: 2026-10-21` header and the JSON body.